While speeding up a video-game dialogue tool, a developer recalls a request header and a price from something she read months ago. She is about to build her Claude API change and her cost estimate on those recollections.

The claude-api skill's `/claude-api latency-optimize` workflow, which cuts time per completed task, doesn't rely on memory for such details. Availability, parameters, headers, limits and prices are Claude Platform facts that can change, so they come from a live documentation page fetched in the current session. Each lever, meaning each kind of speed change, names its row in the skill's list of live pages.

The workflow's own guide is held to the same rule. If a fetched page and the guide disagree, the fetched page wins. For the dialogue tool, the header and the price should both be looked up on the current page before the edit and the estimate are written.